A chance to review the draft before the final document exists is built into the complete protocol workflow: the run stops after Step 4, and the final protocol document is produced only when the user is ready. Leading up to that pause, the steps execute in order, beginning with Step 0, and the whole sequence spans Steps 0-5. This is how Full Protocol mode works in the clinical-trial-protocol skill, part of the anthropics/healthcare repository that Anthropic hosts on GitHub for device and drug trial protocols.